**Comparison: three message channels in the Zoom plugin's iOS bridge**

In the partner-built Zoom plugin for Claude, the virtual-agent skill's iOS JS bridge patterns send data from web content to native iOS code over three message handlers. A message handler is a named entry under `window.webkit.messageHandlers` whose `postMessage` function the JavaScript calls. The channels differ in trigger, destination and payload.

| JavaScript side | Native message handler | Payload |
|---|---|---|
| `exitHandler.handle()` | `zoomLiveSDKMessageHandler` | the string `'close_web_vc'` |
| `commonHandler.handle(e)` | `commonMessageHandler` | `JSON.stringify(e)` |
| `support_handoff` window event | `support_handoff` | `JSON.stringify(e.detail)` |

The exit channel is the only one of the three with a constant payload. It takes no input and always posts the same string:

```js
exitHandler: { handle: function() { window.webkit.messageHandlers.zoomLiveSDKMessageHandler.postMessage('close_web_vc'); } }
```

The common channel serializes the whole event that it is given:

```js
commonHandler: { handle: function(e) { window.webkit.messageHandlers.commonMessageHandler.postMessage(JSON.stringify(e)); } }
```

Support handoff also sends a JSON string, but only of the event's `detail` property:

```js
window.addEventListener('support_handoff', (e) => {
  window.webkit.messageHandlers.support_handoff.postMessage(JSON.stringify(e.detail));
});
```

Wiring separates them too. The exit and common channels are `handle` functions on members of the `window.zoomCampaignSdk.native` object, both defined in the Swift string `exitHandlerScript`. The handoff channel is a direct window event listener in its own Swift string, `handoffScript`. Naming follows the same split: `support_handoff` is both the event name and the native handler name, while `exitHandler` and `commonHandler` post to handlers whose names differ from their own.